**`the answer for <key> is no value the key can hold`**

This Claude Code debug log line reports that a value from a mod's `settings.read` hook was refused:

```text
settings.read: the answer for <key> is no value the key can hold; the settings' own value stands
```

The returned value didn't fit the key's schema, for example by type or by range. The refusal covers the named key alone. While the value doesn't fit, the key keeps what was merged from the settings sources before any hook answered, which the line calls the settings' own value.